**We're already on Claude Opus 5.5, so I assumed the data retention setup carries over to Claude Opus 5.6 without review. Is that right?**

Don't assume so. Claude Opus 5.6 has a data retention requirement, and meeting it is a migration step in two situations: you have ZDR (zero data retention), or you use the model through a cloud platform. Your starting model makes no difference to this step.

For a move from Claude Opus 5.5 in particular, the retention requirement is one of two things to check first. The other is whether your code edits earlier turns of a conversation. What does carry over from Claude Opus 5.5 is your thinking and tool choice settings, and the prices are the same.